**`claude plugin validate` and `.lsp.json`**

`claude plugin validate` checks a Claude Code plugin's files from the shell, but an invalid `.lsp.json`, the file that declares language servers, still passes it. To check that file, load the plugin and open the **Errors** tab in `/plugin`. If any entry is invalid, Claude Code skips the file and the tab shows:

```text
Invalid LSP server config for ".lsp.json"
```